The `data` array returned by the Compliance API's `GET /v1/compliance/apps/sessions/remote` holds one object per remote session, a Cowork session running in an Anthropic-managed cloud environment. `id` identifies the session, `created_at` gives its creation time (RFC 3339, UTC) and `organization_uuid` names its organization. `claude_project_id` is the project it is bound to, or null with no project binding. `agent_id` identifies the automated agent that owns it and is null for user-owned sessions. At most one of `user` and `agent_id` is set.